Samuel's customers use his invoicing tool through a Claude connector. One writes in to say that the login began, then Claude showed "Authorization with the MCP server failed." Samuel needs a short list of places to look.

That error usually appears after the OAuth flow has started, on claude.ai or in the desktop app. The most common causes on the MCP server developer's side are:

- **Issuer mismatch:** the metadata `issuer` differs from the issuer that signs the tokens.
- **Audience mismatch:** the token's audience doesn't line up with the canonical server URL.
- **Missing PKCE support:** the authorization server doesn't implement S256 PKCE.
- **Refresh failures:** expired refresh tokens need RFC 6749-compliant error codes.
- **Slow token endpoint:** `/token` sends no response bytes within 10 seconds.
- **Redirect to a different host:** Claude drops the `Authorization` header, and the target returns `401`.